An operations manager at a software company has heard that her privacy team's vendor now works inside Claude. She wants to confirm that it exists and see how it describes itself before she mentions it at a staff meeting.

The vendor is DataGrail, and it has a plugin listing in the Claude marketplace at claude.com/marketplace/plugins/datagrail. The listing's tagline reads "Secure, production-ready AI orchestration for privacy". That wording is the listing's own description of the product, so she attributes it to DataGrail's listing when she repeats it.

To set it up, she opens the listing and selects "Add to Claude", which opens in a new tab. The same page describes the plugin's purpose, automating privacy operations tasks through agentic workflows within Claude, and names the tools that come with it.